**Q: Called `SetEvent()` in the Zoom Windows Meeting SDK, and no callbacks ever run. Why?**

Four things are worth checking, according to the Zoom plugin's troubleshooting guide. First, the Windows message loop must be running; the guide's version calls `PeekMessage()` with `PM_REMOVE`, then `TranslateMessage()` and `DispatchMessage()` for each message. Second, the pointer to your event listener, the object whose methods receive the callbacks, must still be valid and not deleted prematurely. Third, the listener has to be set before you call SDK methods. Fourth, allocate the listener with `new`, because the guide says that the SDK manages its lifecycle. The same checklist applies when authentication or meeting status changes but your app produces no output.